**`/claude-api managed-agents-secure`**

`/claude-api managed-agents-secure` is a command of the `/claude-api` skill, added in Claude Code 2.1.304. It takes the settings of a Managed Agents agent and compares them with the security guide that Anthropic has published. The command performs the comparison only and changes nothing.

```
/claude-api managed-agents-secure
```